**Q: If my store lacks one of the systems the Claude for commerce reference expects, do I need to dig through the system prompt and tool list and delete everything that mentions it?**

Hand-deleting isn't needed. Claude for commerce, the open-source blueprint for shopping and merchant agents, provides configuration flags for switching off systems you don't have. When you turn a system off, the tools tied to it drop out, and so do its lines in the prompt.

Setting these flags is one step in adapting the reference by hand. The other steps are implementing the shopping or merchant backend interface over your services and setting your brand name, assistant name, and voice.